`matter.md` is the file that describes one matter in the commercial-legal plugin's matter-workspace skill (anthropics/claude-for-legal). Its template records four fields near the top: the slug, the opened date, the status and the confidentiality level.

```markdown
**Slug:** [slug]
**Opened:** [YYYY-MM-DD]
**Status:** active
**Confidentiality:** [standard / heightened / clean-team]
```

Six sections follow: Parties, which names the client and the counterparty, then Matter type, Key facts, Matter-specific overrides, Related matters and Notes on confidentiality.